Retention of conversation history and compliance coverage are properties of Claude Managed Agents (beta) that the environment choice leaves untouched. Wherever a command physically runs, its result has to get back to the model, and it does so by passing, along with the conversation history, to the Anthropic-operated service. That flow is the same when Anthropic runs the sandbox in a cloud environment and when you run it yourself as a self-hosted sandbox.